# Troubleshooting: Get Slack Channel for Claude Tag does not return 200

This entry covers failed calls to the beta Claude API endpoint `GET /v1/organizations/claude_tag/slack_channels/{id}`, which reads one Slack channel set up for Claude Tag.

**The status is 403.** Four distinct errors on this endpoint share that status, so the status alone does not say which one occurred. Read `error.details.error_code` in the response body. The endpoint's own codes are:

- `api_key_scope_missing`
- `claude_tag_writes_not_enabled`
- `compliance_configuration_restricted`
- `organization_level_scoped_api_key_required`

**The status is 503 and the URL has `include_inherited=true`.** That query parameter asks the API to fill `settings` with what applies in the channel after the settings levels above it are taken into account. When one of those levels could not be read, the endpoint fails the request with 503 instead of resolving against that level.

**You are unsure which identifier goes in the URL.** The `id` path parameter is a string that starts with `slch_`. A response also contains a `slack` object with two other identifiers, as in Anthropic's sample:

```json
"slack": {
  "channel_id": "C0456EFGH",
  "workspace_id": "T0123ABCD"
}
```

These two values are separate from the top-level `id` field. If the last segment of your URL looks like `C0456EFGH`, you have used the `channel_id` from `slack`, and the path calls for the `slch_` identifier.

**The failure matches none of these cases.** Like any Claude API method, Get Slack Channel can also return the API's general HTTP errors.